A cron job written by a surf-forecast site's developer checks every few minutes whether containers have died and also trims oversized log files. He planned to extend it to the tunnel containers he is adding.

The reference Docker Compose file for MCP tunnels on Claude Platform (research preview) declares this behavior itself. Both long-running services, `cloudflared` and `mcp-proxy`, include the same block:

```yaml
restart: unless-stopped
stop_grace_period: 30s
logging:
  options:
    max-size: "10m"
    max-file: "3"
```

The restart policy is `unless-stopped`, the grace period on stop is `30s`, and logs are limited by a `max-size` of `"10m"` and a `max-file` of `"3"`. The `setup` service, used for provisioning through `docker compose run --rm setup`, has none of these lines. Since the file is a reference approach, he can adapt the values to his host.